A developer on a ticket-booking site hard-coded an alert at "more than 1% errors" because the number felt right. He has no idea whether 1% is unusual for this service, and he wants a principled line before letting anything invoke Claude automatically.

The monitoring loop in Claude Academy's AI-native SDLC playbook uses control bands for this. A control band is a range around a metric's normal level. A deterministic detection script takes that level as the mean of the last 30 days of hourly readings. It also computes sigma (σ), the standard deviation, which measures how far readings usually stray from the mean. The 1σ band ends at the mean plus one σ, the 2σ band at the mean plus two, and so on. With a mean of 0.2 and a σ of 0.02, the 3σ band ends at 0.26.